A plugin author edits the display information in his plugin's `plugin.json` file, then opens the Installed tab in Claude Code and sees different text from what he wrote. He suspects a stale copy and reinstalls twice.

The explanation lies in which source Claude Code prefers. Version 2.1.265, released September 8, 2026, changed plugin display metadata to prefer the marketplace entry over `plugin.json`. This order applies on the Installed tab and in the output of `claude plugin details`. The `plugin.json` file still has a role: it fills the gaps that the marketplace entry leaves. To change what users see in those two places, he updates the plugin's marketplace entry wherever it already supplies a value, and then checks the result with `claude plugin details`.